**Send tools of the local Microsoft 365 connector**

"Send tools" names a group of eight write tools in Claude Desktop's local Microsoft 365 connector: `outlook_send_mail`, `outlook_send_draft`, `outlook_forward_mail`, `outlook_create_event`, `outlook_update_event`, `teams_send_chat_message`, `teams_send_channel_message`, and `teams_reply_channel_message`. By default Claude asks the user before each call to one of them, and their prompts don't offer an approval for more than one call. The group includes two calendar tools despite its name.